Organization Admin is the Claude Console role required for setting up Enterprise Frontier Safeguards (EFS), a beta feature of Claude Platform. A person with this role accepts the EFS terms on behalf of the organization. That acceptance adds one capability to the role: an Organization Admin can then turn off Anthropic Human Review. Doing so for a workspace on Claude Platform also turns on Access Transparency, the record of Anthropic personnel access to covered data, for that workspace, and it can't be turned off later.